**The "locked period" error in TRES Finance**

A "locked period" error on a TRES Finance mutation means that the timestamp falls within a locked accounting period, according to the tres-cost-basis skill of the TRES Finance plugin for Claude Code. Mutations are the GraphQL write operations that the skill runs, such as creating a reevaluation. When one fails with this error, the skill tells Claude to explain the cause to the user and to say that they may need to unlock the period first.